**Custom provider, endpoint requires an API key. How does the Claude API prove who it is when it delivers spans?**

It uses the **Request headers** field of the OpenTelemetry destination, the configuration in the Claude Console that holds your endpoint and its authentication. Enter your observability platform's API key header there, and the Claude API sends it with each request to the destination. For an endpoint that takes a bearer token, the header could be:

```text
authorization: Bearer YOUR_OBSERVABILITY_API_KEY
```

Two cautions apply. Put credentials only in header values, and in no other part of the form. Also keep your own copy of the key, because the Console doesn't show header values again after you save.